A platform on Amazon Bedrock that forgets an end customer's project ID may never see a failure: the Claude request can succeed while Enterprise Frontier Safeguards (EFS) isn't applied to it. A mistake with the user profile, which identifies the end customer to Anthropic, is visible, since a request with an absent or mismatched profile is rejected with a 400 error. To get EFS, every call carries both the project and its linked profile and is sent to the project Region's `bedrock-runtime` endpoint.